**Q: My understanding is that hookify rule files all sit in `.claude/` and are meant to be gitignored. Have I got that right?**

Yes on both counts. The writing-hookify-rules skill of the hookify plugin (anthropics/claude-plugins-official) places all rules in the `.claude/` directory. Each rule is a markdown file that follows this naming scheme:

```
.claude/hookify.{descriptive-name}.local.md
```

The middle part is a name that describes the rule, so a rule about dangerous `rm` commands could be saved as `.claude/hookify.dangerous-rm.local.md`. For version control, the skill says to add this line to `.gitignore`:

```
.claude/*.local.md
```

That entry covers every rule file, because they all end in `.local.md`.